**What to leave out of an MCP group charter**

Shared rules on meetings, communication channels, reporting and similar matters need not be copied into a Model Context Protocol (MCP) group's charter, since they bind every group automatically. The charter is for details particular to the group. An Interest Group may also skip any template section labeled "(WG only)", whereas a Working Group must fill those sections in. Both points come from SEP-2149 (MCP Group Governance and Charter Template; created 2025-01-15; Final), whose Part 1 carries the common governance rules.